**Running srt as root, every command dies with `Operation not permitted` while writing a uid map. Why?**

A root caller (euid 0) of Anthropic Sandbox Runtime (`srt`) on Linux needs `CAP_SETFCAP` in its capability bounding set. Bubblewrap's user namespace maps the caller's uid, and Linux 5.12, along with older distribution kernels that backported the change, lets a namespace map uid 0 only when its creator held that capability. Without it, every sandboxed command fails as you describe, and `initialize()` refuses to start once bubblewrap has confirmed the problem. The capability is in Docker's default set, but `capsh --drop=cap_setfcap` or a tightened `CapabilityBoundingSet=` removes it. Grant it to the calling process, or run as a non-root user, for which none of this applies.